# Questions and Answers: Widgets, Tools and Mid-Call Features in MCP

The answers below reflect the `build-mcp-server` skill, part of the mcp-server-dev plugin in anthropics/claude-plugins-official. MCP stands for Model Context Protocol.

**What is an MCP app?**
It is a remote HTTP MCP server that also provides UI resources, which are interactive widgets shown in chat. Charts, live dashboards, visual previews and pickers with search are the skill's examples.

**Does a widget have to be rebuilt for each host?**
The skill says an MCP app is "Built once, renders in Claude *and* ChatGPT."

**Must an MCP app be remote?**
Usually it is, but it can be shipped as MCPB, a local server bundled with its runtime, when the UI needs to drive a local app.

**Which tool design goes well with widgets?**
Pattern A, one tool per action, is singled out because every widget binds naturally to a single tool. The pattern is meant for small action spaces of under about 15 operations. Each tool has a tight description and a schema that validates inputs precisely, and the skill says the full list removes the need for discovery round-trips.

**Why does the tool layout deserve attention?**
Tool schemas go straight into Claude's context window. For that reason the skill says the division into tools matters more than most people expect.

**Can a tool ask the user a question without a widget?**
Yes, through elicitation, which the server triggers during a tool call to request input with no UI to build. Host support is still rolling out (Claude Code ≥2.1.76), so the skill requires a capability check and a fallback.

**How does sampling differ from elicitation?**
Both are server-triggered and happen mid-tool. Elicitation obtains input from the user, whereas sampling is for tool logic that needs LLM inference.